`client.beta.organization.analytics.usage.list` is the Python SDK method that reads token usage from Claude Platform's Usage and Cost Analytics API (beta). With `time_bucket_width="1d"` and `group_by=["model"]`, it returns one row for each model and day that has usage, largest `total_tokens` first.

```python
client = anthropic.Anthropic()

rows = client.beta.organization.analytics.usage.list(
    starting_at="2026-09-01T00:00:00Z",
    ending_at="2026-09-08T00:00:00Z",
    time_bucket_width="1d",
    group_by=["model"],
    limit=10,
)

for row in rows:
    print(f"{row.starting_at} {row.group.model}: {row.usage.total_tokens}")
```

The loop reads each row's start time, model, and total token count.